A data analyst at a bike-share company writes Python scripts that crunch ride logs, and she wants the nightly script to get a plain-language summary from Claude. Before wiring in real data, she needs a first request that works.

The Anthropic Python SDK for Claude Platform is the package to use. It installs from PyPI:

```bash
pip install anthropic
```

She creates a client with `anthropic.Anthropic()` and calls the Messages API through `client.messages.create`, passing the model ID for Claude Opus 5.6, a `max_tokens` value and a list of messages. Each message is a dictionary with a `role` and `content`.

```python
import anthropic

client = anthropic.Anthropic()
message = client.messages.create(
    model="claude-opus-5-6",
    max_tokens=1024,
    messages=[{"role": "user", "content": "Hello, Claude"}],
)
print(message.content)
```

The reply is in `message.content`. Once that prints, she swaps the greeting for her ride statistics.